Jun uses Claude Code in VS Code through Amazon's Bedrock. His colleague Aisha isn't on a third-party provider but keeps telemetry turned off. Both have been typing out which files they have open, and Aisha also pastes in the commands she just ran, because Claude couldn't look them up.

Claude has two VS Code tools for this: one lists the open tabs, and the other reads recent terminal commands. Claude Code 2.1.353 (December 18, 2026) widened where they work. Both tools were changed to work with telemetry off, so Aisha can drop both habits. The tool for listing open tabs was also extended to Bedrock, Vertex and Foundry, which spares Jun from naming his files. That provider extension covered the open-tabs tool alone, so Jun shouldn't count on the terminal-commands tool on Bedrock.